Two counts and one line per task make up the live todo summary in the Claude Agent SDK's progress example: how many tasks are `completed`, how many are `in_progress`, and a label for each. Most rows show the task's `subject`. A row that is currently in progress swaps in a different label when one was supplied, the task's `activeForm`, and keeps `subject` otherwise. In this Python version, `tasks` is a dict keyed by task ID.

```python
completed = len([t for t in tasks.values() if t["status"] == "completed"])
in_progress = len([t for t in tasks.values() if t["status"] == "in_progress"])

for task_id, task in tasks.items():
    text = (
        task["activeForm"]
        if task["status"] == "in_progress" and task.get("activeForm")
        else task["subject"]
    )
    print(f"{task_id}. {text}")
```